A fact-checker at a research shop notices that a chart slopes down while the paragraph beside it says margins improved. She asks what else a final pass for errors should cover. The accuracy checks in the quality checklist of the earnings-analysis skill, in Anthropic's anthropics/financial-services repository, name her problem directly: charts must match their text descriptions. Four other checks sit in the same group. Numbers must match the company's reported results exactly. The math behind estimates and valuation must check out. There must be no typos in the ticker, the company name or the numbers. The date must be current. In practice she compares each reported figure with the company's own release, recomputes the estimate and valuation arithmetic, proofreads the identifiers, and confirms the date, all before the report is published.